One Claude API call in a .NET app may deserve an extra retry while the others keep their current settings. The Anthropic C# SDK supports this by chaining `WithOptions` before the method and building modified options through a C# `with` expression. With `client` as an `AnthropicClient` and `parameters` as a `MessageCreateParams`:

```csharp
var message = await client
    .WithOptions(options =>
        options with { MaxRetries = 3 }
    )
    .Messages.Create(parameters);
```

To raise the count for the client as a whole, write `AnthropicClient client = new() { MaxRetries = 3 };`. Both forms rely on the same property, `MaxRetries`, which replaces the default of two retries.